**I've run the tools Claude asked for on Bedrock and I have the outputs. What's left to do?**

One step remains in the tool use workflow with Claude on Amazon Bedrock. Take all the tool result parts you generated (each one is the formatted output of a tool request), package them into a user message, and send the entire conversation history back to Claude along with the original tool schemas, the descriptions of your tools. Claude can then give the user a complete response.

With the Python helper functions from the Claude Academy Amazon Bedrock course, that looks like this:

```python
add_user_message(messages, run_tools(parts))
text, parts = chat(messages, tools=[get_current_datetime_schema])
```

The first line runs the tools and appends their results as a user message. The second line sends the whole history and the schema to Claude.